Two colleagues at a wedding-seating planner get different results on Monday morning. The bookkeeper can already view billing for the team's new Claude Platform workspace, while the backend engineer who requested it has no access.

Nothing is broken. A workspace is a subdivision of an organization's API usage, and only two organization roles carry into workspaces automatically. Organization admins receive Workspace Admin access to all workspaces, and organization billing members, like the bookkeeper, receive Workspace Billing access to all of them. The engineer is an organization developer. Organization developers and organization users inherit nothing, so an admin has to add them explicitly to each additional workspace.

On Claude Platform on AWS and Claude Models on Google Cloud (Anthropic managed), members and workspace roles aren't assigned, and the cloud provider's IAM controls who can call the API in a workspace.